Model deprecations, a page of the Claude Platform documentation, tracks where each Claude model stands in its lifecycle and what retirement commitment applies to it. No model is left out, so it serves for current and legacy models alike. For a legacy model such as Claude Haiku 4.5, whose status is Active (legacy), it is the place to check how long the model remains available. The address is https://platform.claude.com/docs/en/about-claude/model-deprecations.